A game studio uses Claude to write dialogue for non-player characters and has just scored it with `/claude-api build-eval`. The narrative lead wants the exact conversations kept beside the code, because writers will cite them when debating tone. Meanwhile a colleague ran a separate eval for a weekend prototype that is being dropped.

The workflow ends with three choices, and these cases fit the two that are not the default. "Commit the eval and transcripts" adds the `traces/` directories, which hold run transcripts, to the runner, inputs, grader and `.claude/hillclimb/<flow>/`. It is only worth it when the transcripts themselves are evidence wanted in the repo, as they are for the narrative lead. "Don't commit" suits only a one-off that won't be rerun, such as the prototype. Otherwise the recommended choice is to commit the eval without `traces/`.